**How do teammates know what work is left?**

*With several Claude Code teammates going at once, is there some common place that shows what's done and what's up for grabs?*

Yes. An agent team in Claude Code has a shared task list. Through it, agents can check the status of tasks and claim work that's still available. The condition is tool access: this applies to agents that have the Task tools, which are `TaskCreate`, `TaskGet`, `TaskList`, and `TaskUpdate`. The list is one of the ways a team shares information, alongside direct messages between teammates and the notifications a teammate sends the lead session when it stops. Agent teams are experimental, and you enable them with `CLAUDE_CODE_EXPERIMENTAL_AGENT_TEAMS=1` in settings.json or your environment.